**Is there a `resume()` method in the Python SDK for a paused web search, or do I call `create` again?**

Call `client.messages.create` again. In the Anthropic Python SDK, a `pause_turn` response (the server-tool loop hit its iteration limit) is completed by a new request whose last message is the paused assistant content, with the same `tools`:

```python
if response.stop_reason == "pause_turn":
    continuation = client.messages.create(
        model="claude-opus-5-6",
        max_tokens=4096,
        messages=[
            {"role": "user", "content": "Search for latest AI news"},
            {"role": "assistant", "content": response.content},
        ],
        tools=[{"type": "web_search_20250305", "name": "web_search"}],
    )
```

Here `response` is the first call's result. The pattern sends no container ID and assumes the Resumable Messages beta is off. If the response includes a `container`, send its ID back too.